# Comparing two 400 errors in Claude Code

Both of these errors carry status 400 and both come from the receiving end of a Claude Code request, but they object to different things.

```text
API Error: 400 Request rejected as unprocessable by the model (too many or oversized images, or unsupported parameters)
API Error: 400 ... context_management: Extra inputs are not permitted
```

**The first refuses the request as a whole.** The wording is the API's own, and it says that the model cannot process what was sent. It lists possible reasons without pointing to a particular item. Claude Code v2.1.290 or later can respond by removing older images and documents and submitting the request again. Releases before that could get stuck, with a session holding hundreds of images failing on each turn. When the message persists in a conversation that contains images or documents, take them out yourself: press Esc twice to go back to a point before the turns that added them, or run `/clear` for a fresh start.

**The second refuses one field.** The endpoint that got the request does not accept one of its inputs, and the message tells you which one. In the example it is `context_management`. The field name is the first clue to the cause.

The field `diagnostics` shows why the name matters. This error is often tied to a gateway that relays requests, yet before v2.1.302 it could name `diagnostics` when no gateway existed. The trigger was a provider change in a running session: one that had already used the Anthropic API moved to Amazon Bedrock or Google Cloud's Agent Platform with no restart, for example because `/setup-bedrock` was run in another Claude Code window. On those older versions, `/clear` in that session or a restart resolves it.